**Which worker belongs to which job?**

A code-migration tool shows a tree view: each job at the top, with the agents working on individual repositories underneath. Status updates from dozens of workers arrive mixed together, and the developer can't place them in the tree.

In Claude Managed Agents (beta), a job like this is a workflow run, and each of its agents works in its own session thread. Status events from those threads arrive on the session's event stream, and each names its thread in `session_thread_id` (`sessionThreadId` in Java, `sessionThreadID` in PHP, `SessionThreadID` in C# and Go).

The link to the run comes at creation time. A thread belongs to a run when its `session.thread_created` event carried that run's `workflow_run_id`. Record the thread-to-run mapping from that event, then use `session_thread_id` on later status events to find the right branch.